`generate_review.py` is the script in the skill-creator skill (anthropics/claude-plugins-official) that builds the eval viewer, which displays a skill's test results for a human. In both Cowork and Claude Code, Claude is told to always generate the viewer with this script after running tests, not to write its own HTML, and to do so before evaluating the results or revising the skill itself. The aim is to get examples in front of the human as soon as possible. The skill repeats the point because, by its account, the Cowork setup seems to disincline Claude from generating the viewer.